**Quitting while helpers are still busy**

Wei Ling, a QA engineer, tries to exit Claude Code before a meeting, but helper agents are still combing through test logs. A warning appears, and she doesn't want to lose their progress.

When a Claude Code session is exited while some kinds of background work are running, such as subagents or workflows, a `Background work is running` dialog warns that the work stops. Choosing `Move to background and exit` backgrounds the session the same way the `/background` command does and returns her to the shell. Backgrounded subagents carry over when everything they started can move too, while a running dynamic workflow continues only when Claude relaunches it. The session then appears in agent view (`claude agents`, in research preview). The option isn't shown when agent view is turned off.